**Three forms of code execution tool result content in the Claude beta Messages API**

An error, a result block or an encrypted result block: these are the three forms that code execution tool result content takes in the Claude beta Messages API. The types `BetaCodeExecutionToolResultErrorObject`, `BetaCodeExecutionResultBlock` and `BetaEncryptedCodeExecutionResultBlock` are the alternatives of `BetaCodeExecutionToolResultBlockContent`. A parallel set of three param types, listed below, forms `BetaCodeExecutionToolResultBlockParamContent`.

```
BetaCodeExecutionToolResultBlockParamContent =
  BetaCodeExecutionToolResultErrorParam
  or BetaCodeExecutionResultBlockParam
  or BetaEncryptedCodeExecutionResultBlockParam
```